A hobbyist who runs a home-automation server reads that hardly anyone uses the protocol's built-in way of sending server log messages to a client, and wonders why it was not simply cut. He relies on it himself. The feature is Logging in the Model Context Protocol (MCP).

People like him are the reason it was not cut at once. SEP-2577, the MCP proposal created on 2026-04-14, acknowledged that adoption of Roots, Sampling and Logging was low but noted that the features were still in use. Removing them immediately would have caused unnecessary churn and disruption for users, client and server owners, and SDK builders. The proposal chose a deprecation window instead, so the ecosystem could migrate at its own pace. His server can keep sending `notifications/message` during that window while he plans a replacement before the features may be removed.